Turning off Anthropic's human review for a Workspace requires Anthropic's approval. A newly created workspace whose Terraform configuration says nothing about review ends up `enabled`, while an existing one is left at whatever it already has. The setting is a String named `type`, either "disabled" or "enabled", under `inference_data_privacy.human_review` in the `anthropic_beta_workspace` resource of the Anthropic Terraform provider. Anthropic must have enabled the organization for human review control first, or the apply fails with a 400.